An administrator at a consultancy wants last month's integration usage for the marketing group. Several people joined or left the group mid-month, and his home-made join against today's member list gets their activity wrong.

The `rbac_group_id` filter on the Claude API's Get Connector Usage endpoint scopes results to an RBAC (role-based access control) group:

```
GET /v1/organizations/analytics/connectors?starting_date=2026-03-01&ending_date=2026-04-01&filter[]=rbac_group_id:{id}
```

The value is either the tagged id, `rbac_group_...`, as emitted in responses and by the spend-limits API, or a bare group UUID. The filter uses time-of-usage attribution: it matches users who held the group at any point during each covered UTC day. Someone who left marketing on March 12 therefore counts on March 12 and on the earlier days they held the group. The endpoint requires a Claude Enterprise plan and an API key with the `read:analytics` scope.